Two services at a bike-share company call the Claude API, one of them written in Go. The team wants both to react to one particular failure and let the rest bubble up, but the catch-all handlers they wrote treat every failure alike.

The November 4, 2026 update to Anthropic's SDK gave them a way to be selective. Each Claude API error code received its own exception class, so a handler could catch just the class for the cause it cared about. Go was the exception to that design: there, each error code was a constant. The Go service therefore checks the error's code against the matching constant, while the other service catches the matching class. Both had to update to the latest SDK version before error codes could be used.